"The path to an AI-native SDLC," Anthropic's article on starting an AI-native software development lifecycle, lists the owners that most organizations need. There is an executive sponsor for engineering, security and assurance. A product owner is responsible for the specs and the intent, which states what to build. A tech lead writes the review policy, and a security lead is involved from the start. A platform engineer and a release or change manager build and run the approval gates.